**Standard JSON parsing for Claude Sonnet 5.6 tool arguments**

A standard JSON parser is the right way to read tool call arguments from Claude Sonnet 5.6, since the model can escape them differently than Claude Sonnet 4.5, Claude Sonnet 4 or Claude Haiku 4.5 did. In Python:

```python
import json

args = json.loads('{"text": "done\\n"}')
args["text"] == "done"  # False: the value ends with a newline
```

The comparison illustrates a second change, relevant when migrating from Claude Sonnet 4: string values retain their trailing newlines. Review any code that depends on an exact match.